**Q: Am I right that refreshing a hold in claude-for-legal's legal-hold skill produces a new numbered document instead of reusing the first filename?**

You are. In the litigation-legal plugin, `--refresh` writes `legal-hold-v[N].docx` to the matter's folder using the next version number. The notice resembles the original issuance but opens with "This is a reaffirmation of the legal hold originally issued [date]." It lists the current scope, amended if needed, and asks recipients to acknowledge again.

Two records change as well. The matter's `history.md` gets an entry, and the matter log `_log.yaml` gets updated `last_refresh` and `next_refresh` values. The `custodians` list in that log, which names the people under the hold, is modified only if it changed.